A member's role in a claude.ai organization governs four actions on the Security posture page, which is headed **Security Center**: seeing the page, attesting on it, clearing an attestation, and turning the page off and on. Different roles allow different subsets of these four. One condition sits above all of them. Security posture must be available to the organization, or no role gives any access to the page.